Five points shape a well-made pitch for a new Claude notebook: what problem it solves for users, which API/SDK features it demonstrates, what users will learn, how the notebook is structured at a high level, and how it differs from existing cookbooks. In the Claude Cookbooks Issue & Contribution Guidelines, these become the five parts of a strong proposal, labeled problem statement, Claude capabilities, learning objectives, outline and differentiation.